# How to Write Agent Frontmatter, Following the `ticket-analyzer` Template

The create-cowork-plugin skill, part of the cowork-plugin-management plugin in Anthropic's knowledge-work-plugins repository, offers `ticket-analyzer` as its sample agent inside the `engineering-workflow` example plugin. These steps reproduce its shape.

1. **Create the file.** An agent is a Markdown file in the plugin's `agents/` folder, here `agents/ticket-analyzer.md`.
2. **Open the frontmatter**, the block of fields between `---` lines. The template uses five fields: `name`, `description`, `model`, `color` and `tools`.
3. **State when the agent applies.** The sample description reads: "Use this agent when the user needs to analyze tickets, triage incoming issues, or prioritize a backlog."
4. **Embed `<example>` blocks in the description.** Each one has a `Context:` line, a `user:` message, an `assistant:` reply and a `<commentary>` that explains why the agent fits.
5. **Set the remaining fields.** The sample uses `model: inherit`, `color: cyan` and `tools: ["Read", "Grep"]`.
6. **Write the instructions** as body text below the closing `---`.

Shortened to the first of its two examples, the start of the file looks like this:

```markdown
---
name: ticket-analyzer
description: Use this agent when the user needs to analyze tickets, triage incoming issues, or prioritize a backlog.

<example>
Context: User is preparing for sprint planning
user: "Help me triage these new tickets"
assistant: "I'll use the ticket-analyzer agent to review and categorize the tickets."
<commentary>
Ticket triage requires systematic analysis across multiple dimensions, making the agent appropriate.
</commentary>
</example>

model: inherit
color: cyan
tools: ["Read", "Grep"]
---

You are a ticket analysis specialist. Analyze tickets for priority, effort, and dependencies.
```

The omitted second example covers a user with a large backlog, and its commentary calls backlog prioritization a multi-step autonomous task well suited to the agent.